**Preserved thinking stops at the conversation's edge**

Preserved thinking, a property of Claude models including Claude Fable 5.1, Claude Mythos 5.2 and Claude Haiku 5.5, allows no transfer of reasoning into a new conversation. Each thinking block's signature records the system prompt, tools and messages that came before it, and the Claude API requires a match. A branch keeps its thinking when it replays the history unchanged up to the fork point. Any other kind of new start begins from a summary.